Publish, and the app is live right then; edit it later, and no review follows. Most Sign in with Claude apps (beta) don't behave this way: they can show **In review** after submission, and certain changes send them back for another review. The immediate path in the Claude Console belongs to organizations that Anthropic invoices, an arrangement called invoiced billing.